**Turning checkboxes into a URL**

The admin portal at an online tutoring company lets managers tick several Claude products and see their combined spending. The developer holds the ticked items in an array and needs to know how to express them in a request.

In the Claude Enterprise Analytics API, which reports engagement, adoption, and cost data for Claude Enterprise organizations, a parameter that accepts a list is written in bracket notation. The name ends in `[]`, and the whole parameter appears once per value. Selecting chat and Claude Code gives `products[]=chat&products[]=claude_code`.

This Python snippet builds that string:

```python
selected = ["chat", "claude_code"]
query = "&".join(f"products[]={p}" for p in selected)
# products[]=chat&products[]=claude_code
```

A third ticked product adds a third `products[]=` pair. Other list parameters, such as `group_by[]`, follow the same notation.